A team lead at a logistics software firm reviews pull requests for a Windows client built on the Zoom Meeting SDK. He wants a short checklist that catches broken listener classes before they reach the build server.

The partner-built Zoom plugin in Anthropic's knowledge-work-plugins repository gives four critical rules in its Virtual Method Implementation Guide. First, implement all pure virtual methods, the ones declared with `= 0`, with no exceptions. Second, include methods inside `#if defined(WIN32)` blocks, which are required despite the conditional. Third, remember that the SDK version matters, because different versions have different required methods. Fourth, use exact signatures: parameter names can differ, but types and order must match exactly.

With these rules, he can approve a renamed parameter and reject a reordered one. When a pull request changes the SDK version, he asks for the required methods to be checked again.